# Runbook: recovering a Managed Agents session after a web tool `session.error`

**Applies to:** Claude Managed Agents (beta, header `managed-agents-2026-04-01`) sessions whose agent toolset configures `web_search` or `web_fetch`.

**Trigger.** The session emitted `session.error` and went back to `idle`, although the API had accepted the agent's web settings earlier.

**Background.** Acceptance at create or update time is not the final check. A session examines the configuration once more when it first initializes the tool. A setting that has stopped being valid by then produces the error event, and the session makes no retry, so waiting does not help.

**Procedure.**

1. Correct the setting on the session by updating the session's tools. An idle session accepts changes to `allowed_domains` or `blocked_domains` this way, and the replacement lists govern the remainder of the session.
2. Make the same correction on the agent. This step is what lets new sessions begin with the corrected configuration.
3. Send a new `user.message` to continue the work.

**Extra care for multiagent sessions.** A multiagent session has several threads, some of them running agents named in the `predefined_agents` list of `subagents`. After step 1, each thread picks up the new domain lists on its next turn. The update leaves a listed agent's own lists untouched, however. Those remain what that agent's definition specified at the moment the session was created.

**SDK names.** The domain fields are spelled `allowedDomains` and `blockedDomains` in Java and PHP, and `AllowedDomains` and `BlockedDomains` in C# and Go.